Refresh tokens in Claude Platform Linked billing (beta) renew a customer's OAuth access token, and getting one has two conditions. Your app must have the **Offline access** setting on, and the customer must approve `billing:attribution offline_access`. If a customer's approval left out `offline_access`, have them approve again. The new approval replaces their connection (the record that ties their Claude organization to your user profile) and yields a refresh token, with no unlink needed.